The Zoom plugin is a partner-built Claude plugin kept in Anthropic's knowledge-work-plugins GitHub repository, under `partner-built/zoom-plugin`. Its video-sdk skill contains a guide titled "Cloud Recording" at `skills/video-sdk/web/examples/recording.md`, which explains how to control cloud recording in the Zoom Video SDK for Web. The topics are starting and stopping a recording, pausing and resuming it, reading its status, reacting to recording events, and handling the consent that participants give for individual recording.